**Why an after-tool hook gets only 10 seconds in Claude Code**

A hook that runs after a tool call and is limited to 10 seconds points to one keypress. That limit applies to Claude Code's `PostToolUse` hooks when you pressed `Ctrl+Enter`, the press ended the turn during a running tool, and the tool then finished. If the hooks were cancelled immediately, check for an exception: you may have queued a `!` command before your messages, or background tasks may be off, as with `CLAUDE_CODE_DISABLE_BACKGROUND_TASKS`. Under conditions like those, `Ctrl+Enter` has the same effect on the hooks as `Esc`.